Dates on the sample organization invite in the Claude API reference are written as strings like `"2024-10-30T23:58:27.427722Z"`, not as numbers. That particular value belongs to `invited_at`, and two more fields, `expires_at` and `accepted_at`, hold timestamp strings as well. All three appear in the example response of Get Invite, the beta endpoint `GET /v1/organizations/invites/{invite_id}`.